**Giving Google Cloud the location and instance it needs for gateway metrics**

Metrics sent to Google Cloud must carry a location and an instance. For a Claude apps gateway that forwards to `https://telemetry.googleapis.com` with `auth: { google: {} }` (Claude Code v2.1.284 or later on the gateway server), an administrator supplies them as fixed OpenTelemetry labels, together with the project ID. In `gateway.yaml` they belong under `telemetry.resource_attributes`, named `cloud.region`, `service.instance.id`, and `gcp.project_id`. Replace the sample values with real ones.

```yaml
telemetry:
  resource_attributes:
    gcp.project_id: example-project
    cloud.region: example-region
    service.instance.id: example-instance
```